Ngozi, a systems administrator at a university research group, is sorting hosts into two piles: those needed while setting up a machine and those needed while Claude works on it. She operates a Claude Code self-hosted environment, which runs cloud sessions on her own runners and is in public beta on Team and Enterprise plans.

`downloads.claude.ai` (port 443) belongs in the first pile. It is needed at install time, when she installs or updates Claude Code on the host with the native installer; the `install.sh` script itself is served from `claude.ai`. At session runtime it matters only when sessions install plugins from the official Anthropic marketplace.

`storage.googleapis.com` (port 443) belongs in the second pile. Sessions use it at runtime for the plugin install counts and metadata shown in `/plugin`.